**Beta**, the badge on an MCP tunnel's page in claude.ai, doesn't choose the leak procedure for a research preview tunnel in Claude Enterprise. Seeing it is a reason to start with the research preview response, but the specific steps come from the banner or token that the page displays. A banner reading "This is a beta tunnel" leads to steps that archive the tunnel permanently. The text "Use connect tokens for this tunnel," or a **Beta token**, leads to a different set of steps.